A data team installs two Claude Code plugins. One makes agent calls of its own. The team lead asks whether the second plugin could copy such a call and run it early, and whether approving the first plugin's call frees everyone else's.

Claude Code's sec-default mod, the security default for organizations, covers this case. It remembers a plugin's `$.agent.call` from the `agent.call` event, the same way it remembers the model's calls, and keeps each maker's newest 256. Those calls are matched against every person's mod (a plugin built on a hooks module) except the plugin that made them. An allow of such a call clears and excuses that plugin's own calls alone, so it does nothing for the second plugin. A call made under a tool's alias stays remembered until the person's next prompt.